**Error codes of the Claude API External Keys endpoints**

The External Keys endpoints, found under `/v1/organizations/external_keys` in the Claude API, define four error codes across two HTTP statuses:

- `external_key_in_workspace_policy`: HTTP status 400
- `external_key_validation_failed`: HTTP status 400
- `external_key_validation_timed_out`: HTTP status 400
- `external_key_changed`: HTTP status 409

Three of the four codes share status 400, and `external_key_changed` alone uses 409.